**"Give Claude a goal, not rules"**

"Give Claude a goal, not rules" is a lesson that Carl Johnson, a sales development leader at Anthropic, drew from building the company's buying agent on Claude Managed Agents. In his September 30, 2026 account, explaining the agent's goal worked better than a detailed list of instructions. His example was the simple statement "Your goal is to understand customer requirements, qualify prospects, and recommend the best plan", which was more effective than listing every qualification requirement in a flowchart.